**Q: I keep hearing that agents can be tricked by malicious text. Where do those attacks come from, and what reduces the risk?**

A: This is called prompt injection. Anthropic's "Zero Trust for AI Agents" guide says defenses must address both direct attacks through user input and indirect attacks through external data sources.

According to the guide, three measures greatly reduce the risk. Input isolation treats all natural-language inputs as untrusted. Constitutional classifiers are AI-based systems that scan prompts and responses for manipulation attempts. Limiting attack surfaces restricts who or what can interact with the agentic system. These come in addition to escalation triggers, which require human review before certain actions, and scope limitations on what the agent can access.